Two machine learning engineers disagree over whether their product should use one model for everything. One of them points to how Delight.ai settles the question. According to Clara Park, an engineer on Sendbird's AI/ML team, Delight.ai maintains an internal test set built from real examples of the behaviors it cares about: hallucinations, out-of-scope handling, and intent classification edge cases. "Whichever model performs best on a given task is what we use," she said.

The choice is made per task because the tradeoffs shift. Summary generation needs to be fast. Hallucination detection can afford to be slower, but accuracy matters more there. A team copying the method would collect its own real examples, run the candidate models against them, and assign each task to the best performer.